`ANTHROPIC_AUTH_TOKEN` should be unset if you intend to carry on in the same shell after an `org:admin` session with the Claude Platform `ant` CLI. The admin sign-in to a Claude Console organization exported the token into that variable and cleared `ANTHROPIC_API_KEY`, so also set `ANTHROPIC_API_KEY` again if you use it. Closing the shell is the alternative and reverses both environment changes.

```bash
unset ANTHROPIC_AUTH_TOKEN
```